Anthropic Sandbox Runtime (`srt`) isolates the network on Windows with a machine-wide Windows Filtering Platform (WFP) filter set. The filters block outbound connections from processes running as the `srt-sandbox` account, except loopback to the proxy port range, and the proxies listen inside that range. Two limits are documented. The filters do not follow a sandboxed process that puts a different token on a thread before creating a socket, and they do not follow traffic that a system service carries on the process's behalf.